Getting a clone of a GitHub repository into the sandbox of a Claude Managed Agents session (beta) happens when the session is created. You pass the repository in `resources` as an object whose `type` is `"github_repository"`. Apart from `type`, only `url` is required, so this Python call, which uses an existing agent and environment, is enough for a public repository:

```python
session = client.beta.sessions.create(
    agent=agent.id,
    environment_id=environment.id,
    resources=[
        {"type": "github_repository", "url": "https://github.com/org/repo"},
    ],
)
```

Add `"mount_path": "/workspace/repo"` to choose the directory, or `"authorization_token": "ghp_your_github_token"` to supply a GitHub token.